**I'm looking for the request ID on the object that comes back after denying a connector request, and I can't find one. How am I supposed to refer to it?**

It has no ID of its own. The Deny Connector Request endpoint of the Claude API returns a `BetaConnectorRequest`, known as a Connector Request, which gathers into one object the requests that the organization's current members made for one directory connector. You address it by `directory_connector.id`, the `mcpd_`-prefixed ID of the connector's listing in the connector directory.

That value is also what goes in the path of `POST /v1/organizations/connector_requests/{directory_connector_id}/deny`. The object belongs to the Connectors API, a beta for Claude Enterprise organizations without HIPAA readiness enabled, which requires the `anthropic-beta: ce-connectors-2026-09-16` header.